Features that have not yet joined the standard API on Claude Platform are opened with beta headers, which cover experimental features and new model capabilities. The agent toolset of Claude Managed Agents is such a feature: its built-in tools, from `bash` to `web_search`, are in beta on every model. Using them requires this exact header value:

```
managed-agents-2026-04-01
```